**Adding the resumption beta header to an app that already handles refusals**

An engineer adds `resumption-2026-10-08` to Claude API requests in an application whose refusal logic follows the general "Refusals and fallback" guidance. Two code paths now need review: the one that reacts to a `refusal` stop, and any that relies on server-side fallback. For both, a more specific rule set applies, and it overrides the general one on every point of conflict. That rule set is the refusal and fallback guidance for Resumable Messages, the beta feature that the header enables.